One settings template serves every customer of a small vendor that sells a tender-writing assistant on self-hosted Claude Managed Agents. The template names all secrets with `tenders_` at the front, which suited the first customer on Google Cloud. The next customer uses HashiCorp Vault.

The value in question is `secret_store.prefix`, the start of the name of each secret that the server creates. Its last character has to suit the secret manager in `secret_store.type`:

| Type | Prefix ends with |
| --- | --- |
| `hashicorp_vault` | `/` |
| `aws_secrets_manager` | `/` |
| `gcp_secret_manager` | `-` or `_` |
| `azure_key_vault` | `-` |

So `tenders_` is valid only for `gcp_secret_manager`. The Vault customer needs `tenders/`, which would also suit AWS. A customer on Azure needs `tenders-`, which Google Cloud's store accepts as well.